To get code suggestions from a helper that is read-only, give a Claude Code subagent a `tools` line of `Read, Grep, Glob`. Configuration goes between the `---` markers as YAML frontmatter, and whatever follows in Markdown serves as the system prompt:

```markdown
---
name: code-improver
description: Scans files and suggests improvements for readability, performance, and best practices. Use after writing or modifying code.
tools: Read, Grep, Glob
model: sonnet
---

You are a code improvement specialist. For each issue you find, explain
the problem, show the current code, and provide an improved version.
```

Saved as `~/.claude/agents/code-improver.md`, this definition becomes the `code-improver` subagent, usable in every project on your machine.